RAG mode in a Claude project is not necessarily permanent. RAG, or retrieval augmented generation, activates when project knowledge approaches or exceeds the context window limit, and if that knowledge later falls below the threshold, Claude can automatically convert the project back to context-based processing. RAG for projects is a paid-plan feature, included with Pro, Max, Ultra, Team, and Enterprise.